Before a team workshop, Oksana wants to run the same expense-approval agent on OpenAI's framework and on Claude's, side by side, and she needs a setup that works on every laptop.

The Claude Cookbook notebook "Migrating from the OpenAI Agents SDK" (March 9, 2026) builds that agent with the OpenAI Agents SDK and then ports it to the Claude Agent SDK in Python. It installs these packages:

```bash
pip install "openai-agents==0.9.3" claude-agent-sdk python-dotenv
```

Both SDKs run live, so the `.env` file must contain `OPENAI_API_KEY` and `ANTHROPIC_API_KEY`. The notebook loads them with `load_dotenv()` and asserts that each one is present.

The pin to 0.9.3 is deliberate: `openai-agents` is pre-1.0 and its API changes frequently. If a colleague bumps the version, the `Agent`, `Runner` and `@function_tool` signatures should be re-verified, so Oksana keeps the pin for the workshop.